One key message, a set of supporting messages, and a single Zebra BI dashboard with a chart for each: these parts make up an IBCS data story as the Zebra BI plugin for Claude tells it, IBCS being the notation its charts follow. The starting material is a dataset, and the telling happens within the conversation. The plugin's skill for this is named data-story.